**Q: If I ask Claude for Teachers for a quiz, I'm still expected to check it myself before my students see it, right?**

Yes. Anthropic describes the workflow in Claude for Teachers, its free offering for US K-12 educators and districts, as a draft followed by the teacher's judgment. You ask Claude for a lesson or quiz, and Anthropic says it drafts one in minutes. The next steps belong to the teacher, in Anthropic's words: "You review, adjust, and decide what's right for your class and get back time to teach." The drafting speed and the time saved are Anthropic's own claims, which it presents under the heading "More time with your students."